**I keep repeating my preferences and background to Claude for every task. Where should that stuff live now that chat and Cowork are merged?**

The new Claude experience gives you three places. Preferences meant for every conversation go in Instructions for Claude, under Settings > Your Claude, or under Settings > Account if you have the older Settings layout. Material for related work belongs in a project, which keeps files, instructions and context together, and projects work in every conversation. Memory helps as well: Claude draws on what it remembers from your chats when it works on tasks for you. Your questions and longer tasks sit together in Recents, so earlier work is in one list.